**Anthropic proxy paths for delivered connectors**

Three URL patterns match the Anthropic proxy paths for connectors delivered to Claude Code self-hosted sessions:

```text
https://api.anthropic.com/v2/ccr-sessions/*
https://api.anthropic.com/v1/code/sessions/*
https://api.anthropic.com/v1/code/mcp/*
```

Adding entries that match these paths to a URL-based `allowedMcpServers` allowlist keeps the claude.ai connectors, such as GitHub, Slack, and Linear, available alongside your other allowed servers. Without them, the allowlist blocks delivered connectors, since Claude Code applies that policy setting to them as well. Self-hosted environments are in public beta and offered on Team and Enterprise plans.